Booking a community tennis court means choosing a date in a form and then picking a slot on a drawn court schedule. A developer writing a booking assistant has scripted the form fields but is stuck on the part that only makes sense visually.

The browser use tool on Claude Platform covers both halves. It lets Claude navigate, read, and interact with webpages in a browser that the developer's own application runs. Claude approaches a page in two ways: through its structure, meaning the accessibility tree, elements, forms, and tabs, and through screenshots and viewport coordinates. The date form can be handled as elements, and the schedule as an image with positions on it.

To turn the tool on, the developer adds `{"type": "browser_toolset_20260801"}` to `tools` in a Messages API request. These are live pages, so their content is untrusted input, and a booking that Claude submits can be a real one.